**Q: I'm on a regular Windows laptop. Can I use Claude Code's built-in sandbox to limit what shell commands can touch?**

Not on native Windows. The sandboxed Bash tool ships as part of Claude Code and relies on operating system primitives to restrict filesystem and network access for the commands Claude runs through the Bash, PowerShell, and Monitor tools. Even though PowerShell commands are among the ones it covers, native Windows hosts are unsupported. You have two ways forward on that laptop: run Claude Code inside WSL2, where the Bash sandbox works, or isolate it with a container or a virtual machine.